**Q: I figured I can't start a misconception diagnosis with Claude until I've got a spreadsheet ready to upload. Right?**

No upload is required to start. The diagnostic, where Claude questions you to locate the flaw in your reasoning, runs on conversation alone. A file matters only if you also want a personalized workbook built from your own numbers. In that case, export your data as CSV or XLSX and attach it. Claude Opus 5.5 then scans across the whole dataset and constructs the analysis around your actual figures. So you can describe the concept you're stuck on today and skip the attachment unless the workbook is something you want.